Shoppers on a secondhand furniture marketplace search for "small oak desk with drawers" and get fifty plausible listings, with the best match often far down the page. The developer has been adjusting hand-written scoring rules to push better listings up.

A reranker does this job. It takes a query and a list of documents and returns them ranked by relevance to the query. Voyage AI by MongoDB, the provider covered in Anthropic's embeddings guide, offers four, each called with `rerank()` in the `voyageai` Python package.

`rerank-3` has the highest accuracy and is recommended for most applications, which makes it her starting point. `rerank-3-lite` is optimized for latency and cost. `rerank-2.5` is the previous generation of `rerank-3`, and `rerank-2.5-lite` is the previous generation of `rerank-3-lite`. All four have a context length of 32,000 tokens. She passes in the shopper's query with the candidate listings and displays the returned order.